Three slides are blank in the quarterly review that Oksana assembles for a hotel group on Claude Enterprise: how actively staff use Claude, how far it has spread, and what it costs. Last quarter she filled them from a staff survey and an invoice.

The Claude Enterprise Analytics API has endpoints for those three kinds of data: engagement, adoption and cost. Engagement and adoption cover user activity, active-user summaries, and project, skill and connector usage. Cost and usage reports cover the spending. The data is organization-wide and spans Claude products such as chat, projects and Claude Code.

Oksana needs an Analytics API key, which the primary owner creates on the API settings page in claude.ai. Amounts arrive as decimal strings in cents, so `"41280.000000"` means $412.80 USD. Claude Code used through Amazon Bedrock is not returned by this API.